Safety data from an unapproved user profile can end up in the bucket of a workspace that has Enterprise Frontier Safeguards (EFS) on. This happens on Claude Platform because Anthropic might not refuse every request from such a profile, and EFS continues to cover the ones it doesn't refuse. A platform that treats an unrefused request as evidence of approval can thus be wrong, and it can't identify unapproved profiles by waiting for a 400 approval error such as `storage_not_approved`.